**`headersHelper` retry after a 401 or 403**

`headersHelper`, the command that generates headers for a Model Context Protocol (MCP) server, is re-run automatically when a tool call returns `401 Unauthorized` or `403 Forbidden`. Claude Code applies the trust rule for project and local-scope servers to this run as it does to any other. It then reconnects with the fresh headers and retries the call once. Only if that retry also fails does `/mcp` mark the server as needing authentication.